An operator stops a website-crawling agent while two crawls are underway and plans to resume the conversation tomorrow. The history still says that those crawls are running.

With async tools on the Claude Messages API, a call's state is read only from the conversation, so the application closes open calls on exit. A Python `finally` block collects finished results, marks each still-running call as failed, stops the work and adds the results to `messages`:

```python
finally:
    unsent = take_finished(0)
    for tool_use_id in running:
        content = f"{sites[tool_use_id]}: This tool call was stopped before it finished. Its outcome is unknown."
        unsent.append({"type": "tool_result", "tool_use_id": tool_use_id, "content": content, "status": "failed"})
    running.clear()
    stop.set()
    executor.shutdown(wait=False, cancel_futures=True)
    if unsent:
        add_results(unsent)
```

Here `stop` is a `threading.Event`, `executor` a `ThreadPoolExecutor`, `take_finished` collects completed calls, and `add_results` appends them. No request is sent. The results matter if `messages` is saved and sent again later.